Some mornings the dock-status feed behind a bike-share assistant goes down. The developer's workaround has been to catch the exception and hand Claude an empty string, which looks the same as a station with nothing to report.

The Claude API has a specific way to report that a user-defined tool (a function the application executes on Claude's behalf) has failed. The application still sends a tool result, marks it as an error, and includes an informative message:

```json
"is_error": true
```

A useful message here would be "Dock feed timed out for station Harbor Street; no counts available." Given the flag and a message like that, Claude will typically acknowledge the error and then either try a different approach or ask for clarification. For this app, that could mean checking a neighboring station or asking the rider whether another pickup point would do.